A platform engineer named Tomasz maintains an in-house coding agent that is not Claude Code. When pointed at a repository, it looks for one conventional file that explains what the repository offers. He wonders whether Zoom's plugin in the anthropics/knowledge-work-plugins repository will be legible to it.

The Zoom Plugin includes an `AGENTS.md` file at `partner-built/zoom-plugin/AGENTS.md` for this purpose. It describes itself as a "Cross-platform discovery file for agent tools that look for `AGENTS.md`." Inside, an agent finds the plugin's primary capabilities, its primary entry skills with their paths, the repository layout and short usage notes. If Tomasz's agent reads `AGENTS.md`, it learns, for example, that `skills/start/SKILL.md` is the default routing entry point of the Zoom Plugin.